The parent organization in Claude Enterprise never shows up in Claude Console. Its role is to centralize identity across all linked organizations, and it carries no workloads. Claude Console displays only the Claude Console organizations linked beneath it, so the parent's absence while creating an Admin API key is expected. Compliance API callers create a Compliance Access Key in claude.ai for full access, or a Console Admin API key in Claude Console for Activity Feed access.